**Prompt Review: The Meal Planning Prompt**

This review looks at a change made to a meal planning prompt in the Claude Academy course Building with the Claude API. The change added output quality guidelines, meaning a list of qualities that Claude's response should have.

**The added block**

```
Guidelines:
1. Include accurate daily calorie amount
2. Show protein, fat, and carb amounts
3. Specify when to eat each meal
4. Use only foods that fit restrictions
5. List all portion sizes in grams
6. Keep budget-friendly if mentioned
```

**Measured effect**

In testing, the prompt's evaluation score rose from 3.92 to 7.86. The score more than doubled, simply because Claude was told exactly which elements to include.

**Reviewer's comments**

Guidelines of this kind can control four aspects of a response: its length, its structure and format, the specific attributes or elements it includes, and its tone or style. This block leans mostly on required elements and attributes. Lines 1 to 3 name content that the plan must show, which is the calorie total, the protein, fat and carb amounts, and the meal timing. Line 4 limits the foods to those that fit restrictions. Line 5 settles how portions are expressed by fixing grams as the unit. Line 6 is conditional and applies only when a budget is mentioned. None of the six lines sets a length or a tone, although guidelines can set both.

**Recommendation**

Keep the block, and treat it as the default pattern for other prompts. Quality guidelines should appear in almost every prompt written for Claude, where they serve as a safety net for results that are consistent and useful.